# How to resume a session and review a plan with Claude Code in VS Code

These steps use VS Code features that Claude Code shipped in versions 2.1.33, 2.1.45 and 2.1.47, and they describe the behavior those releases reported.

1. **Locate the session.** Open the session picker, the list of past conversations. Claude Code 2.1.33 (February 6, 2026) added the git branch and the message count to it, along with search by branch name. If you remember the branch you were on, type its name.

2. **Pick up work from claude.ai.** That same release brought remote sessions to VS Code, so that users could browse sessions from claude.ai and resume them. The feature was announced for OAuth users, so check how you signed in if you expect to use it.

3. **Wait for the plan to settle.** The plan preview shows the plan Claude proposes. With 2.1.47 (February 18, 2026) the preview updated automatically as Claude iterated, and commenting was enabled only once the plan was ready for review. If you cannot comment yet, the plan has not reached that point.

4. **Reject the plan if it is wrong.** From 2.1.47 the preview stayed open after a rejection so that Claude could revise the plan.

5. **Choose where a permission goes.** The permission destination is the level you pick for a permission: project, user or session. Release 2.1.45 (February 17, 2026) made this choice persist across sessions, so the destination you selected earlier carried over into the next session. Look at it before confirming if you want a different level this time.